Two levels of settings are what a genealogy app's developer has in mind for a Claude agent that tidies family-tree files: a baseline for the tools as a whole, plus an exception for one tool. The Rust code so far defines an agent with no tools at all.

In Claude Managed Agents (beta), the agent toolset holds both levels. The Rust SDK (the `anthropic` crate) builds it with `BetaManagedAgentsAgentToolset20260401Params::new()`. The default configuration goes in `.default_config(...)`, and each `.add_config(...)` call configures a single tool. `.add_tool(toolset)` attaches it to the agent:

```rust
let toolset = BetaManagedAgentsAgentToolset20260401Params::new()
    .default_config(
        BetaManagedAgentsAgentToolsetDefaultConfigParams::new()
            .permission_policy(BetaManagedAgentsPermissionPolicy::auto()),
    )
    .add_config(BetaManagedAgentsWebSearchToolConfigParams::new().enabled(false));
let params = AgentCreateParams::builder()
    .name("Tree Tidier")
    .model("claude-opus-5-6")
    .build()
    .add_tool(toolset);
```

These types are all in `anthropic::types::beta::agents`. With the `auto` permission policy shown, a tool call can pause for approval, which the app answers in its event-stream loop.